A long-horizon agentic workload on the Claude API may need the judgment of a higher-intelligence model without paying that model's rates for every token. One arrangement lets a faster model, called the executor, do most of the generating and receive strategic guidance mid-generation from a more intelligent model, called the advisor. Quality comes close to advisor-solo results. This pairing is the advisor tool, released as a beta on April 9, 2026 and enabled by sending `advisor-tool-2026-03-01` as the beta header.